**A teammate warned me never to write `name: my-plugin:fancy` in a plugin skill because Claude Code repeats the plugin prefix. Still true?**

Only on older versions. From v2.1.216 through v2.1.245, Claude Code doubled the plugin prefix when a plugin skill's frontmatter `name` already carried it. On v2.1.246 or later, Claude Code doesn't add the prefix again if the `name` starts with the plugin's own prefix, so this line in `SKILL.md` gives `/my-plugin:fancy`:

```yaml
name: my-plugin:fancy
```

You don't have to include the prefix at all. In a plugin skill, `name` sets the last segment of the command and the plugin prefix stays in place, so `name: fancy` also produces `/my-plugin:fancy`.